**Shrink it or refuse it?**

An image that is too big for a Claude model's resolution can meet one of two outcomes in the Messages API: automatic scaling, or rejection of the request. Automatic scaling needs no configuration, since it is the default. A developer who prefers a failed request over a changed image has to opt in on that image's content block. The control is the optional `transformations` field, whose `oversized_image` key takes `"downsize"` for scaling and `"error"` for rejection.

```json
"transformations": { "oversized_image": "downsize" }
```

The line above states the default explicitly.